**Stateless MCP over HTTP: is there a version header, and is it optional?**

There is one, and it is mandatory. Under SEP-2575 ("Make MCP Stateless", created 2025-06-18), the Model Context Protocol's HTTP transport MUST pass the protocol version as an HTTP header:

```
MCP-Protocol-Version: 2025-06-18
```

The header tells the server which version of the MCP specification the client is using for that specific request, so it belongs on every request. Servers should reject requests where the version is missing or unsupported. The value MUST also match the version in the request payload's `_meta` field, or the server MUST return `400 Bad Request`. SEP-2575 is Final and preserved as a historical record, so verify against the current MCP specification.